Detailed specifications belong in references/, material for different use cases goes in examples/, and SKILL.md stays centered on core fundamentals. Beyond placing content, an update should revise frontmatter when new fields appear, keep the wording in imperative/infinitive form, and confirm that the examples run on current Claude Code. These six instructions are the Maintenance list in the README of the plugin-dev command-development skill, the slash command guide in anthropics/claude-plugins-official.